**Q: What let Claude Fable 5 keep going so long on Cognition's tasks without losing the thread?**

The claude.com article on Cognition, dated July 10, 2026, credited the model's long horizon, the length of time it could work self-sufficiently, to staying clear-headed in messy context. Debugging gave one illustration. Claude Fable 5 was the first model to properly use Cognition's internal debugging tools: it paged through logs in the browser and drew conclusions despite the noise. Cognition is the company that builds Devin, an autonomous AI software engineer, and it has run nearly every Claude generation since the start.